If a platform forwards its end customers' HTTP headers to Claude, one header must be overwritten under Enterprise Frontier Safeguards (EFS, in beta) on Claude Models on Google Cloud (Google managed). It's the one that states which end customer a request is for, and its value is that customer's user profile ID, which starts with `uprof_`. SDK users don't write it by hand, since the SDK sets it from a parameter (`user_profile_id` on `messages.create` in Python). The header's name is `anthropic-user-profile-id`.